A support-desk tool built on Claude Managed Agents cleans up after agents' human owners change teams. Weeks later a manager asks which services a departed teammate had connected, and the developer finds no record at all. The cleanup job had been deleting vaults, the per-user collections of third-party credentials.

Deletion of a vault or of a credential is a hard delete, and the record is not retained. Where an audit trail matters, the job should archive:

```
POST /v1/vaults/{id}/archive
POST /v1/vaults/{id}/credentials/{cred_id}/archive
```

Archiving a vault purges its secrets but retains the records for auditing, and they show up in lists when `include_archived=true` is passed. Delete remains suitable for things like throwaway test vaults whose history nobody needs. Vaults are in beta under the `managed-agents-2026-04-01` header.